**Listing API keys for one Workspace**

When only one Workspace's Claude API keys are of interest, the organization's key listing can be narrowed by passing that Workspace's ID in the query string. The value is a single string, and the filter can be omitted. Its name is `workspace_id`, and it belongs to the beta List API Keys endpoint, `GET /v1/organizations/api_keys`. Below, `$WORKSPACE_ID` holds the ID:

```bash
curl "https://api.anthropic.com/v1/organizations/api_keys?workspace_id=$WORKSPACE_ID" \
    -H 'anthropic-version: 2026-10-21' \
    -H "Authorization: Bearer $ANTHROPIC_API_KEY"
```